# Design note: a lookup tool for Claude API service accounts

**Goal.** An internal tool takes a service account ID and shows which identity it belongs to. In the Claude API, a service account is a non-human identity that has a name and exists inside the caller's organization.

**Data call.** The tool uses the beta Get Service Account endpoint, `GET /v1/organizations/service_accounts/{service_account_id}`. Each request retrieves one account by ID, so the tool sends one request per lookup.

**Scope of the display.** The tool presents identity only. A service account is purely a name plus an organization, and authorization lives on the federation rules that reference it. The tool therefore does not claim to explain an account's authorization. Its interface tells users that federation rules are the place to look for that.

**Credentials.** The endpoint needs an OAuth access token with the `org:admin` scope, and it does not accept Admin API keys. Either of two origins works for the token, and the design uses both:

- A developer testing the tool by hand runs `ant auth login --scope org:admin`.
- The deployed tool obtains its token through a workload identity federation rule.

**Headers.** Besides the `Authorization: Bearer` header that carries the token, the endpoint accepts two optional headers. `anthropic-version` takes a string, and the tool sends `2026-10-21`. `anthropic-beta` takes an array of `AnthropicBeta` values. The tool omits it, which is permitted because the header is optional.